Structured formats and freeform text play separate roles in state management for Claude agents. JSON or another structured format suits information such as test results or task status, because it makes schema requirements explicit to Claude. Unstructured text, kept in a file like `progress.txt`, works well for general progress notes and context. Both recommendations appear in Anthropic's prompting guidance for current Claude models, including Claude 4.6 and later models and Claude Haiku 4.5.